**Confirming that a plugin folder loaded mid-session**

To see whether a new plugin folder made it into a running TypeScript Agent SDK session, look for its path among the loaded plugins, then check `result.commands` for its commands and `result.agents` for its subagents. The `result` comes from the call that added the folder to the query `q`:

```typescript
const result = await q.reloadPlugins({
  addPlugins: [{ type: "local", path: "/opt/my-app/plugins/reports" }]
});
const paths = result.plugins.map((plugin) => plugin.path);
```

When loading worked, `paths` contains `/opt/my-app/plugins/reports`. That call is `reloadPlugins()` with the `addPlugins` option, available from Agent SDK v0.3.301 and Claude Code v2.1.301.